For a newsletter tool, a developer's first draft creates an agent run, stores its ID, and then makes another request just to say what the job is. On a self-hosted Claude Managed Agents server, the second request is unnecessary. `client.beta.sessions.create` in the Python SDK accepts `initial_events`, a list that carries the opening message within the request that creates the session:

```python
session = client.beta.sessions.create(
    agent=os.environ["AGENT_ID"],
    environment_id=os.environ["ENVIRONMENT_ID"],
    initial_events=[
        {
            "type": "user.message",
            "content": [
                {"type": "text", "text": "List the files in the working directory."}
            ],
        },
    ],
)
```

Here `client` is an `Anthropic()` instance, with `ANTHROPIC_BASE_URL` and `ANTHROPIC_API_KEY` set to the server's address and server API key. The agent begins working immediately, and `session.id` holds the `sesn_` identifier for watching it or writing to it later.